# Worked example: why `/*` didn't let Claude reach `/graphql`

An admin connects an authorization server through Claude Tag's federated agent access. To limit where the returned access token can go, the admin fills in **Allowed API paths** with one entry, `/*`, expecting it to cover everything. A teammate then asks Claude to query the GraphQL API, and Claude reports HTTP 403:

```text
request blocked: this credential lists allowed API paths, and this path is not under one of them or could not be read safely
```

**Step 1: read the reason.** It has two possible causes. Either the request's path isn't under any listed path, or it contains something that **Allowed API paths** can't contain.

**Step 2: compare paths.** The admin checks the path Claude used, `/graphql`, against their own record of the list. In this setting `*` matches only a literal `*`, so `/*` doesn't cover `/graphql`. Capitalization must also match, so an entry of `/GraphQL` would have failed as well.

**Step 3: choose the fix.** Had Claude simply picked a wrong path, the admin would have asked it to use one under a listed path. Here Claude really needs `/graphql`, so the allowed API paths themselves must change. Editing **Path prefixes** in the **Edit connection** dialog looks related, but it doesn't add the path.

**A variation.** Suppose the needed path sat in the token endpoint's folder, or held something that can't be listed. The admin would then have Claude use another path, or move the API to a different host and connect the server again with **Allowed API hosts** that don't cover the token endpoint's host.